Priya joined a logistics company where all Claude traffic goes through an internal gateway. On her new laptop, Claude Code answers prompts normally, but her attempt to get quicker replies from Claude Opus 5.5 ends with "Fast mode is currently unavailable."

Fast mode is Claude Code's high-speed configuration, toggled with `/fast`. On the Anthropic API, Claude Code normally confirms the organization's availability with a request to `api.anthropic.com` before offering it. Behind an LLM gateway, this message can appear when Claude Code never sends that check and has no earlier successful check cached. Two configurations cause it:

* `ANTHROPIC_BASE_URL` points at the gateway, and `ANTHROPIC_API_KEY` holds a gateway-issued key that isn't in Anthropic API key format.
* `CLAUDE_CODE_DISABLE_NONESSENTIAL_TRAFFIC` is set, so the check is skipped.

Priya's key came from the gateway team, which matches the first case. Setting `CLAUDE_CODE_SKIP_FAST_MODE_NETWORK_ERRORS=1` restores fast mode in either configuration.